**Self-hosted workers: which platforms, which API, which models?**

Two platforms offer them: the Claude API and Claude Platform on AWS. On each, self-hosted workers come through the Managed Agents API, the status is beta, and the model coverage is listed as all models. These workers are the processes that pick up Claude Managed Agents sessions and execute their tool calls in sandboxes you host yourself. Neither platform has a generally available version, so moving between the Claude API and Claude Platform on AWS leaves the beta status unchanged. The feature's required beta header is `managed-agents-2026-04-01`.